An overnight job at a regional bank updates group membership in Claude Enterprise. One morning the automation specialist finds that a request failed with HTTP status 400, and she wonders whether anything was changed and whether to run it again. The Claude organization API returned this code, with the details object `RBACGroupOwnerAccessUnconfirmedErrorDetails`:

```
error_code: "rbac_group_owner_access_unconfirmed"
```

It answers both questions. The API could not finish checking whether an RBAC Group in the request grants owner access, so it made no change. Sending the same request again will not help, which means a retry loop in the job is of no use for this error. The specialist needs to go to the organization's admin settings in Claude and make the change there.